A paralegal uses an in-house tool that sends Claude an entire bundle of lease agreements with each question. The bundle does fit in the prompt, but the answers are weaker than the ones he gets when he copies in a few clauses by hand.

Fitting is only part of the issue. Claude becomes less effective with extremely long prompts, and its performance degrades when there is too much information to sift through. That is a drawback of placing a whole large document in the prompt.

His manual habit is close to Retrieval Augmented Generation (RAG), which automates it. The tool's developer breaks the leases into smaller pieces called chunks, searches for the ones relevant to each question, and includes only those in the prompt. Claude then works from focused context, provided the retrieved chunks contain what the answer requires.